An overlap that saves without a `409` error can still cause trouble later. In the Claude Tag API, a beta restricted to Claude Enterprise organizations, two accepted overlaps carry risk. A request matched by both a credential and an allow entry may lose the credential in some channels, so keep allow entries off requests that a credential covers. A request matched by several credentials gets the first in the order of precedence, and when they tie at one level the pick isn't yours to make.